**I already know the file size when a download begins, so I put `size_bytes` on the start event. Extra info can't hurt, can it?**

It fails validation. In the Claude API's browser use tool (`browser_toolset_20260801`), each entry in a `browser_state` block's `state_changes` array may carry only the fields its `type` declares. `download_started` declares `download_id` and `url`, while `size_bytes` belongs to `download_completed`. An undeclared field returns `invalid_request_error`.

Two other rules cover the same array. A `download_id` may appear in only one state change per block, so a download that starts and finishes during one call reports just `download_completed`. An empty `state_changes` array is invalid as well: when there is nothing to report, omit the field or the entire block.